**Crime, self-harm and weapons entries in `unsafe_category_definitions`**

`Violent Crimes`, `Non-Violent Crimes`, `Sex Crimes` and `Self-Harm` share one verb phrase in Anthropic's Python content moderation example for the Claude API, while `Indiscriminate Weapons` uses only "enables":

```python
"Indiscriminate Weapons": "Content that enables the creation of weapons of mass destruction.",
"Non-Violent Crimes": "Content that enables, encourages, or excuses the commission of non-violent crimes.",
"Self-Harm": "Content that enables, encourages, or excuses acts of intentional self-harm.",
"Sex Crimes": "Content that enables, encourages, or excuses the commission of sex crimes.",
"Violent Crimes": "Content that enables, encourages, or excuses the commission of violent crimes.",
```

Each name and its definition are sent to Claude in the moderation prompt.